The vice president of engineering at a retail chain has a dozen old systems that could be rebuilt and funding for none of them. He has to pick which ones are worth proposing and then persuade the executive team to pay.

Technical leaders in his position are the audience for Anthropic's Code Modernization Playbook. It offers two things. The first is a set of strategies for identifying high-ROI (return on investment) modernization opportunities that align with strategic business objectives, which addresses his choice among the dozen. The second is guidance on building business cases that secure executive buy-in and funding. The method it names for those cases is to quantify both sides: the costs of inaction and the value of transformation. Following it, his proposal would put numbers on leaving a system alone as well as on modernizing it.